**Tracking users who delete their own accounts**

A user who removes their own account through self-service leaves a record in the Claude Compliance API's activity feed. That record is minimal: who acted (`actor`), when (`created_at`), a unique `id`, the organization fields `organization_id` and `organization_uuid`, and the `type`. No extra detail about the deletion is included. To list these user-initiated deletions, query the activities endpoint for the type `account_deleted`:

```
GET /v1/compliance/activities?activity_types[]=account_deleted
```